**Saving a generated file to disk in Go**

*I have a file id from a Claude code execution result. Does the download call hand me a byte slice to write out?*

It returns an `*http.Response`, so you read from its body. In the Anthropic Go SDK, call `client.Files.Download(ctx, id, anthropic.FileDownloadParams{})`, create a local file, and copy `file.Body` into it with `io.Copy`. Close both the response body and the output file when the copy finishes.

```go
file, err := client.Files.Download(ctx, id, anthropic.FileDownloadParams{})
if err != nil {
    log.Fatal(err)
}
out, err := os.Create(id)
if err != nil {
    log.Fatal(err)
}
if _, err := io.Copy(out, file.Body); err != nil {
    log.Fatal(err)
}
file.Body.Close()
if err := out.Close(); err != nil {
    log.Fatal(err)
}
```

The example names the local file after its id, which is the `FileID` from the result block.